Azure takes two identifiers when you link it in Anthropic's Verification Portal: the directory (tenant) ID and the subscription ID. Google Cloud takes the project ID, and the project number is the wrong value there. AWS takes the 12-digit account ID, and then you answer **Which kind of AWS account is this?** You enter these after clicking **Link account** at https://portal.anthropic.com/linked-accounts and selecting your cloud, then continue with **Next**.